**Q: I want to consume the HTTP body from the Claude API line by line myself in Python. Can I do that, and can I skip the `with` block?**

The Anthropic Python SDK offers `.with_streaming_response` for streaming the response body yourself. You can't drop the `with` block: the context manager is required so that the response is reliably closed.

```python
from anthropic import Anthropic

client = Anthropic()

with client.messages.with_streaming_response.create(
    max_tokens=1024,
    messages=[{"role": "user", "content": "Hello, Claude"}],
    model="claude-opus-5-6",
) as response:
    print(response.headers.get("request-id"))

    for line in response.iter_lines():
        print(line)
```

Inside the block, the example reads a header first and then iterates over the body with `.iter_lines()`, which delivers it in pieces.